Git should serve as the single source of truth for custom Agent Skill source files. This matters especially for organizations that deploy Skills across multiple surfaces, such as the API, claude.ai, and Claude Code. Custom Skills do not sync between those surfaces, so the organization implements its own synchronization process to keep them consistent with one another.